`claude-opus-5-5`, the ID of Claude Opus 5.5, works as a replacement advisor for Claude Opus 5.6 in Claude Platform's beta advisor tool, where an advisor model guides the executor model that performs the task. Opus 5.6 is a Covered Model, a class that requires 30-day data retention unless the organization qualifies for zero data retention with it. Opus 5.5 is outside that class. It can advise the same executors as Opus 5.6, so an executor that accepted one accepts the other.